**Decision Guide: What Governs Each Choice in a Feature Risk Assessment**

The `feature-risk-assessment` skill in the product-legal plugin of Anthropic's claude-for-legal repository hands several choices to a configuration file, to the company or to the lawyer. The file is `~/.claude/plugins/config/claude-for-legal/product-legal/CLAUDE.md`.

**Which header goes on the document?** The configuration file decides. Claude is told to prepend the work-product header from its `## Outputs` section, and the header varies with the user's role (see `## Who's using this`).

**Where is the document saved?** It goes wherever that file's Launch review process says review docs go.

**Is numeric risk modeling needed?** The skill does not supply it, because its analysis is qualitative. If the company has a formal risk framework with numbers, the skill says to use that.

**What happens when legal research returns few or no results?** Claude is told to state how many results came back and from which tool, note that coverage appears thin for the regime or precedent, and ask the lawyer to choose:

- Option 1 broadens the search query.
- Option 2 tries a different research tool.
- Option 3 searches the web. Results are tagged `[web search — verify]` and should be checked against the issuing authority before anyone relies on them.
- Option 4 flags the point as unverified and stops.

**What comes after the assessment?** The lawyer picks from a next-steps decision tree, which closes the document and follows `## Outputs` in CLAUDE.md. Its five default branches are draft the X, escalate, get more facts, watch and wait, and something else. Claude is told to treat them as a starting point and tailor them to what the skill just produced.